To move a Claude API agent to a different model, or to give it a new top-level `effort` value, without paying for an additional cache restart, schedule the change for a moment when the prompt cache is already being lost. Both changes start the cache over on their own. Two moments qualify: the boundary between conversations, and the first request following a compaction, as opposed to the request that triggers it.